A reason for the close is guaranteed from one place but not from the other. The file that Anthropic rewrites in your Case bucket can hold `null` in `status.reason`, which says nothing about why the investigation ended. Teams that use Enterprise Frontier Safeguards (beta) on Claude Platform have a second way to read the same Safety Case, the request to investigate a set of messages, and that route never omits the reason. It is the Safety Cases API.